**`system:serviceaccount:<namespace>:<service-account-name>` as a `sub` claim**

`system:serviceaccount:<namespace>:<service-account-name>` is the Kubernetes format of `sub` in the projected token that an EKS pod uses for Claude API Workload Identity Federation. The token is a JSON Web Token (JWT) signed by the cluster's OIDC issuer, which appears as `iss`. The `serviceAccountToken` projection sets `aud`, and the token also holds `kubernetes.io`, `exp`, `iat` and `jti`.

```json
{
  "iss": "https://oidc.eks.us-west-2.amazonaws.com/id/6FA42E7BFDE8549CB...",
  "sub": "system:serviceaccount:inference:inference-worker",
  "aud": ["https://api.anthropic.com"],
  "kubernetes.io": {
    "namespace": "inference",
    "serviceaccount": { "name": "inference-worker", "uid": "..." }
  },
  "exp": 1775524120,
  "iat": 1775523520,
  "jti": "..."
}
```